**Subject or claims: do I have to pick just one when restricting which GitHub jobs a Claude federation rule accepts?**

You can use both together. A federation rule in Workload Identity Federation (WIF) has a `match` object that sets the conditions a JWT from the issuer must satisfy, and it can hold `subject_prefix` and `claims` side by side:

```json
{
  "subject_prefix": "repo:my-org/my-repo:ref:refs/heads/main",
  "claims": {"repository_owner": "my-org"}
}
```

Here the prefix names the repository `my-org/my-repo` and its main branch, while the claim names `my-org` as the repository owner. With this `match`, GitHub Actions deploys from main can mint tokens that act as the service account in the rule's `target`. Swap in your own organization and repository names.